Context editing, compaction and memory are three ways to manage context in long-running Claude API agents, and they divide by scope. The first two operate within a session: context editing prunes stale turns, while compaction summarizes when the conversation is near the context window limit. Memory works across sessions, persisting state in files that Claude reads and writes. Many long-running agents use all three.